**Test plan: negative cases for a fallback credit client**

*Scope.* Our client uses fallback credit, a Claude Platform beta (`fallback-credit-2026-07-01`). It takes the credit token from a refusal and redeems it on a retry to another model. These cases feed the client simulated rejections, all with status 400 and type `invalid_request_error`, and check its next move.

**Group A: the retry's origin differs from the refusal's.** Tokens are bound to where they were issued.

- A1 simulates `fallback_credit_token: does not belong to this workspace`. Expected: the client resends from the refusal's workspace.
- A2 simulates `fallback_credit_token: does not belong to this organization`, plus the `this account` ending used on Amazon Bedrock and Claude Models on Google Cloud (Google managed). Expected: the client resends with the refused request's credentials.
- A3 simulates `fallback_credit_token: was issued on a different platform`. Either of two outcomes passes: the retry is routed to the issuing platform with the token, or it's sent with the token removed.

**Group B: sending no token is an accepted recovery.**

- B1 simulates `fallback_credit_token: cannot be redeemed from a sandbox with restricted network access; retry without it`, which the API returns when code in a sandbox with limited networking makes the call. Expected: the next request has no token.
- B2 simulates `fallback_credit_token: has already been redeemed; retry without it`. Expected: the next request has no token.
- B3 simulates `fallback_credit_token: invalid or malformed`. Passing behavior is either a request with no token or one with the token exactly as it arrived.